Claude Opus 4.6 and Claude Opus 4.8 were the models etoro's team selected, working through Claude Code, to write most of its new mobile app. etoro's engineers made that call in January 2026. "We realized that Opus was good enough to do a big part of the initial building process," said CEO Yoni Assia. Anthropic's case study says judgment was what set Claude Opus apart for etoro.